**Questions and answers on Predictive Site Ranking in Medidata's connector for Claude**

*What is Predictive Site Ranking?*
It is the part of Medidata's MCP Connector for Claude that deals with clinical trial sites. According to Medidata's listing in the Claude marketplace, it enables a customer to predict which sites align with enrollment goals.

*Who is it for?*
The listing names Intelligent Trials customers as the people whom Predictive Site Ranking serves.

*At what stage of a study is it used?*
Protocol planning is the stage that the listing gives. An Intelligent Trials customer who is planning a protocol, and who has enrollment goals in mind, can use the tool to predict which sites match those goals.

*What determines a site's rank?*
Three bases are stated. Sites are ranked on indication, on past performance and on what the listing calls "various study criteria." Those criteria are not itemized on the marketplace page.

*Which callable tools does the connector list?*
Under its Tools heading, the marketplace page for Medidata's connector shows three names: `get_ranked_sites`, `get_supported_disease_areas` and `search_support_documentation`. They appear as names only, in a single list for the whole connector, without individual descriptions or parameters.

*Is the output a prediction or a record of results?*
The listing presents the capability as a prediction about alignment with enrollment goals. Past performance is one of the things on which the ranking is based, together with indication and the study criteria.